A reading-list app lets people paste links to magazine articles, and Claude opens each one to write a short preview. A developer drafting the help page writes that, because the link-reading feature qualifies for zero data retention, no trace of the visit is kept anywhere.

That sentence overstates things. The feature is Claude Platform's web fetch tool, which retrieves webpage and PDF content, and it is eligible for zero data retention (ZDR), with restrictions applying to Covered Models. A fetch still involves the website at the other end. Website publishers might retain request data, such as the fetched URLs and request metadata, according to their own policies.

An accurate help page separates the two parties. It can describe the tool's ZDR eligibility for `/v1/messages` requests with the `web_fetch` tool, and then say that each magazine's site may keep request data under that publisher's policy.